**How `display: "summarized"` streams on each model**

With `display: "summarized"`, thinking is returned as summaries, and their timing depends on the model. Claude Opus 5.5 streams each summary during the reasoning. Claude Opus 5.6 delivers each one after the reasoning ends, while the rest of the response still streams. During the wait, the API sends an empty `thinking_delta` event about once a second. Streaming clients should show progress in that period and reset any idle timeout on every event.